Re-explaining a research project to Claude, keeping up with new papers and judging a newly released model are three recurring jobs for a scientist. A workspace in which Claude already knows the research handles the first. A weekly report from an agent that looks for new papers in the field covers the second, and a benchmark of five tasks answers whether the new model does the scientist's work better. Learners build all three in Claude Academy's AI Fluency for Scientists (beta).